A JWT names its issuer in the `iss` claim, and the Claude API requires an exact match between that claim and the URL stored for the trusted identity provider; a near match does not satisfy the rule. The stored value is `issuer_url`, a field on the `FederationIssuer` object, which records an external OIDC provider registered by the organization for the RFC 7523 jwt-bearer grant.